Marta runs a two-person advisory practice that helps family-owned businesses find acquirers. Most of her week goes to looking up firms, assembling lists, tracking down the right people and reading up on markets, and she wonders whether Claude can be set up for that kind of work.

The Claude marketplace lists a plugin called Grasp that is aimed at it. Its listing describes it as "Deal-work workflows powered by Grasp company lookup, table creation, import, buyer, transaction, table enrichment, contact, and market research tools." In other words, the workflows draw on Grasp's own tools in eight areas: looking up companies, creating tables, importing, buyers, transactions, enriching tables, contacts and researching markets. Marta can find the plugin at https://claude.com/marketplace/plugins/grasp, where the listing page has an "Add to Claude" link.